An independent adviser has six client meetings this week. Account balances sit in one system, retirement plans in another and client notes in a third, so preparing for each meeting means gathering pieces by hand.

Claude for Financial Advisors, from Anthropic, connects to the four kinds of systems that such a practice relies on: custodian, portfolio, planning, and CRM (customer relationship management) systems.

A plugin covers the recurring jobs. These are onboarding, meeting prep, portfolio reviews, proposals, and compliance reviews. Review steps and an audit trail are built into the plugin. For her week, the meeting prep and portfolio review parts apply most directly, and the onboarding and proposal parts would apply when a new client arrives.